The organization's own key, under customer-managed encryption keys, encrypts tunnel names and certificate authority (CA) certificates for Claude Enterprise MCP tunnels, on the condition that they are added while the key is active. Three other items are encrypted with Anthropic's key instead:

- Token names
- Certificate fingerprints
- Connector URLs